**Code review: a bash script that lifts a Connector Request Block**

The script under review calls the Claude API's Delete Connector Request Block endpoint, part of the beta Connectors API. That API serves Claude Enterprise organizations only, excluding those with HIPAA readiness enabled, and is not offered to Claude Platform (Claude Console) organizations. The purpose of the script is to remove a block so that members can ask for a directory connector again.

```bash
curl https://api.anthropic.com/v1/organizations/connector_request_blocks/$DIRECTORY_CONNECTOR_ID \
    -X DELETE \
    -H 'anthropic-version: 2026-10-21' \
    -H 'anthropic-beta: ce-connectors-2026-09-16' \
    -H "Authorization: Bearer $ANTHROPIC_API_KEY"
```

**The request itself is correct.** It uses the `DELETE` method, places the connector's directory ID at the end of the path, and sends the version header, the required beta header and the key as a bearer token.

**Comment 1: say which key the variable holds.** The name `ANTHROPIC_API_KEY` does not tell a colleague what kind of key to supply. This endpoint accepts an Admin API key with the `write:connector_requests` scope. Please state that in a comment above the command.

**Comment 2: describe what a rerun does.** The pull request description says the script can be run twice with the same outcome. The second response will differ from the first. When a connector is not blocked, the endpoint returns `404`, and a connector whose block has already been removed counts as not blocked. Anyone who reruns the script after a successful deletion should expect that status.

**Comment 3: keep the beta header when refactoring.** Dropping it also yields `404`, and that failure could be mistaken for an already removed block.